A reliability engineer's support bot went quiet overnight when it hit a request cap, and he is looking for a design that avoids a repeat. Delight.ai's setup addresses this. It runs Claude on Amazon Bedrock and on the direct Anthropic API as peer routes. An internal proxy picks between them for each request, based on real-time latency, error rates, and capacity. In Clara Park's words, "Whichever path is responding faster and cleaner gets the request."

Park, an engineer on Sendbird's AI/ML team, explained the motive in terms of what customers pay for. They buy an AI agent specifically because they want 24/7 support, so rate limit errors are critical for Delight.ai and any gap in service counts as a product failure.